An object like `{ input_tokens: 25, output_tokens: 13 }` tells a developer exactly what a given Claude API request used: in this instance 25 input tokens and 13 output tokens. A service that logs token counts per request can take these numbers straight from each response. In the Anthropic TypeScript SDK, they sit in the response property called `usage`:

```typescript
const client = new Anthropic();

const message = await client.messages.create({
  model: "claude-opus-5-6",
  max_tokens: 1024,
  messages: [{ role: "user", content: "Hello, Claude" }]
});

console.log(message.usage);
```